**Our payment provider just emailed asking about the source of funds on our account. I assumed the Orla Finance Ai Recipes bank reply skill is for banks only. Is it?**

No, payment providers are covered too. The skill is orla-recipe-bank-request-reply, in the Orla Finance Ai Recipes plugin on the Claude marketplace, and it answers a request for information about business account activity whether the request comes from a bank or from a payment provider. Source of funds is one of the topics that its listing names, together with the purpose of a payment, a new beneficiary and supporting documents. According to the plugin's listing, no skill sends anything without your yes, so a reply would not go out to the provider unless you agree.